**Worked example: reviewing a vendor contract against a playbook**

An in-house lawyer receives a vendor contract by email and uses Anthropic's Legal Productivity Plugin, from the anthropics/knowledge-work-plugins repository, to review it.

The review depends on a file called `legal.local.md`, which holds the team's playbook and which the plugin's README calls "the heart of the contract review system." Standard positions in the playbook are the preferred contract terms. Acceptable ranges mark what can be agreed without escalation. Escalation triggers name terms that require senior review or outside counsel. The sample playbook treats liability this way:

```markdown
### Limitation of Liability
- Standard position: Mutual cap at 12 months of fees paid/payable
- Acceptable range: 6-24 months of fees
- Escalation trigger: Uncapped liability, consequential damages inclusion
```

The lawyer runs `/review-contract`, uploads the document and gives context: which side the company is on, the deadline and the focus areas. The README's sample wording is "We are the customer, need to close by end of quarter, focus on data protection and liability". Back comes a clause-by-clause analysis with GREEN/YELLOW/RED flags, along with specific redline language (proposed edits to the wording) for the YELLOW and RED items. The lawyer then shares the analysis with the deal team.

Among the plugin's skills, `contract-review` is the one that covers playbook-based contract analysis, deviation classification and redline generation. Two neighbours cover related ground: `nda-triage` holds NDA screening criteria, classification rules and routing recommendations, and `compliance` holds privacy regulations (GDPR, CCPA), data processing agreement (DPA) review and data subject requests. A team can also adjust the plugin's risk assessment matrix to fit its own risk appetite and classification scheme.

The default playbook examples reflect U.S. positions (Delaware, New York, California), so teams under other legal systems must customize the playbook before relying on the analysis. The plugin does not provide legal advice.